Hana copied a Python example that has one LLM plan subtasks and several others write them. It works, but she watches the outputs arrive one after another, and every added subtask makes her users wait longer.

She is seeing how the Claude Cookbook's orchestrator-workers implementation (December 19, 2024) is written. After the orchestrator LLM produces its plan, the worker LLMs are processed sequentially, one at a time. Each worker receives the original task, its own subtask type and description, and any additional context. For better performance, the recipe suggests parallelizing the worker calls with `asyncio` or with thread pools. The number of calls remains N+1, one orchestrator plus N workers, and the recipe still advises against the pattern for latency-critical applications, since multiple API calls add overhead.